**Claude Platform on AWS token counting URL? I assumed it's the Bedrock one with a different hostname.**

The hostname differs, and so does the path. To count the tokens in a message on Claude Platform on AWS (the count_tokens endpoint in the Claude API beta reference), POST to:

```
https://aws-external-anthropic.$AWS_REGION.api.aws/v1/messages/count_tokens
```

Amazon Bedrock's address looks like this for comparison:

```
https://bedrock-mantle.$AWS_REGION.api.aws/anthropic/v1/messages/count_tokens
```

On Claude Platform on AWS, `/v1/messages/count_tokens` comes directly after the host with no `/anthropic` segment. Swapping only the hostname in a Bedrock URL would leave that extra segment behind, so remove it too. Fill in `$AWS_REGION` with your region.